Blocking two actions does not permit the rest. On Claude Platform on AWS, the Zero Data Retention (ZDR) feature lockdown denies `CreateBatchInference` and `CreateFile` on a workspace, yet a role holding only that policy still cannot call `POST /v1/messages`, because no statement allows `CreateInference`. The permissions have to come from an Allow policy attached alongside it. One choice is a single-workspace synchronous inference policy allowing `CreateInference`, `CountTokens`, `GetModel`, `ListModels` and `GetWorkspace` on the workspace ARN. Another is the managed policy `AnthropicInferenceAccess`.